**How to set up Claude for small business**

Anthropic's Claude for small business is set up in three steps. After that, the workflows (prepared tasks that Claude runs for you) follow the schedule you give them.

1. **Connect your tools.** Link your CRM (customer relationship management system), accounting, email and payments with one click each. You can begin with a single tool and add the rest later.
2. **Turn on the workflows.** Install the Small Business plugin and pick what Claude handles. Set a time for each workflow: every Monday, at month-end, or when a new lead comes in.
3. **Approve what matters.** Claude shows its plan before it acts, and you decide how often it asks for approval.

Recurring tasks such as follow-ups, overdue invoices and reorders need to be set up only once. The Monday brief is an example of a scheduled workflow. It arrives in Slack at 6:30 every Monday and highlights your cash, weekend sales, the week ahead and the one thing that needs your attention that day.

**If your system isn't supported yet:** Tell Claude what the system is and what you need from it. Claude can usually build the connection, which lets your other workflows use that data. The new connection starts as read-only, and any changes wait for your approval.

**If you want training:** Anthropic offers hands-on Claude SMB Workshops, partner-led virtual webinars and a free AI Fluency course. Past workshops took place in Raleigh, Tampa, Bentonville, Savannah and Memphis. Past webinars were held with Atlassian, Alignable, TikTok, Clay and Xero.